**Q: When the monitoring agent finds something, what does it hand over? A special incident report format?**

There is no separate format. In the monitoring loop of Claude Academy's AI-native SDLC playbook, the Claude agent writes its diagnosis as intent.md, in the same Stage 1: Plan format that a person would use. It covers the anomaly and its evidence, a proposed outcome, the affected systems and any open questions.

In the playbook's example, the evidence is a 5xx rate of 1.9% at 14:00 against a 30-day mean of 0.2%, shortly after a release that removed a cache. One open question asks who wanted live status. From there the finding goes through the pipeline like any other piece of work.